**Which MCP tunnel hosts skip setup and renewal**

Setup and scheduled certificate renewal are both left out when a further Docker Compose machine is brought into an MCP tunnel that already runs in Claude Enterprise. Its TLS files arrive as copies from the machine that was deployed first. The networking work still applies in full: the machine needs an IP allowlist entry, its outbound connections and the remaining Docker Compose prerequisites. A machine deployed this way is called an added host.